**Smallest possible Terraform config for an Anthropic RBAC group?**

One resource block with one argument is enough. The Anthropic Terraform provider's `anthropic_beta_rbac_group` resource requires only `name`, and the provider's documentation gives this example:

```terraform
resource "anthropic_beta_rbac_group" "example_beta_rbac_group" {
  name = "Engineering"
}
```

Here "Engineering" is just a sample group name, and `example_beta_rbac_group` is the local label that Terraform uses for the resource, so you can substitute your own values for both. Because the block omits the optional `deletion_protection` argument, it takes its default of `true`, meaning Terraform will refuse to destroy or replace the group. The provider is public beta software.